A proxy that an organization runs for Claude Desktop on 3P requests should pass each request through unchanged. In version 19.39161.1 or later, Manual mode sessions in the Claude tab ask the inference provider to review Claude's shell commands and the sub-agents it starts. If the proxy refuses requests that ask for this review, turns in the Claude tab can fail.